To let a batched Claude API request call one of your own functions, such as a stock price lookup, you give the function a name, say what it does, and describe its input as a JSON schema. Those three pieces go in `name`, `description` and `input_schema`, and the definition belongs in that request's `params.tools` array when you call the beta endpoint `POST /v1/messages/batches`. The description can be omitted, but including it is strongly recommended.

```json
{"name": "get_stock_price", "description": "Get the current stock price for a given ticker symbol.", "input_schema": {"type": "object", "properties": {"ticker": {"type": "string", "description": "The stock ticker symbol, e.g. AAPL for Apple Inc."}}, "required": ["ticker"]}}
```